Priya builds a dashboard that counts her team's Claude Code cloud sessions, and the total keeps coming out higher than the number of sessions people started. Her query groups by an ID that changes when someone clears a conversation.

Claude Code's OpenTelemetry export puts two session identifiers on metrics and events. `session.id` is Claude Code's own session ID, and the `/clear` command replaces it. `ccr.session.id` is the cloud session identifier. It appears on sessions that run in a cloud environment and holds the value of `CLAUDE_CODE_REMOTE_SESSION_ID`.

To tell cloud sessions apart, Priya should group or filter on `ccr.session.id` instead of `session.id`. One variable, `OTEL_METRICS_INCLUDE_SESSION_ID`, controls both attributes. It defaults to true, so she only needs to change her query and leave that variable at its default.